Dmitri is a freelance translator who works alone. He saw that Claude offers a plan for businesses and assumed that, as a one-person business, he should buy it. His friend Hana co-owns a bookkeeping practice with one partner and asks whether two people are too few.

The Claude Team plan requires a minimum of two members and is not intended for individual use. Dmitri, working by himself, doesn't meet that minimum. Claude's individual plans are Free, Pro and Max, and those are the accounts for a single person. Hana and her partner do meet the requirement, because two members is enough.

When Hana signs up, she also decides how to pay. The Team plan sign-up offers a choice between monthly billing and annual billing, and she picks one during that process. As the account creator, she must use a business email address.